**Q: Is Legacy ZDR on by default when I deploy Claude in Microsoft Foundry under a brand-new Azure subscription? My company has ZDR elsewhere, if that matters.**

It's off. On Microsoft Foundry, legacy zero data retention (Legacy ZDR) applies only when Anthropic has enabled it for the specific Azure subscription, so a new subscription starts without it.

Having ZDR elsewhere doesn't help. ZDR on a Claude Console organization doesn't carry over to Foundry, and ZDR on a different Azure subscription doesn't carry over either. To have Legacy ZDR on the new subscription, request it through your Anthropic account team or your Microsoft seller. It's available to eligible customers and subject to Anthropic's approval.